The final paragraph of the autonomy block, the system prompt text that has Claude Fable 5.1 proceed on requested work without asking permission, is a safety check:

```text
Before running a command that changes system state (such as restarts, deletes, or config edits), check that the evidence actually supports that specific action. A signal that pattern-matches to a known failure may have a different cause.
```

It ties each state-changing command to evidence for that exact action, so that resemblance to a known failure is not treated as enough.